**Replacing scheduled status messages**

To keep users informed through a long agentic task, an agent on Claude Opus 4.6, 4.5 or 4.1 might have been made to emit a status message at set intervals, such as every third tool call. Claude Opus 5.6 reports on long agentic work unforced. On that model, replace the schedule by prompting for progress updates.